**Q: Our onboarding service is in Go. Which field tells me Anthropic has approved an end customer's EFS profile?**

Check `Programs.Efs.Status`. That spelling applies to the Go and C# SDKs; otherwise the field is `programs.efs.status`. The value `active` means Anthropic has approved the user profile, the record that identifies your end customer to Anthropic for Enterprise Frontier Safeguards (EFS) on Amazon Bedrock.

You read the status by retrieving the profile with its `uprof_` ID. The Python SDK version looks like this:

```python
import anthropic

client = anthropic.Anthropic()

profile_id = "uprof_011CZkZCu8hGbp5mYRQgUmz9"
profile = client.user_profiles.retrieve(profile_id)

print(profile.programs)
```

Have your service wait until the status is `active` before it moves on to creating the end customer's Bedrock project.